# How a Claude Code session keeps and loses information

A Claude Code session works inside a context window, which is its working memory. The window holds the conversation history, file contents, command outputs, CLAUDE.md, auto memory (notes Claude writes for itself from your corrections and preferences), loaded skills, and system instructions. Work adds to it steadily, and `/context` shows what is taking up the space.

Context keeps filling until compaction summarizes it. Compaction is the automatic summarization of your conversation, and Claude Code performs it when the conversation approaches the auto-compact window. You can also start it yourself by running `/compact`, with an optional focus:

```
/compact focus on the API changes
```

## What survives

Not everything in the window is treated the same way when the conversation is summarized.

- **Project-root CLAUDE.md survives.** CLAUDE.md is the markdown file of persistent instructions that you write for Claude. Claude Code loads it at the start of every session as a user message after the system prompt, and after compaction it re-reads the project-root file fresh from disk.
- **Auto memory survives.**
- **Instructions given only in conversation may not survive.** This holds whether compaction ran automatically or you triggered it with `/compact`.

## What this means in practice

Suppose you type "always run the tests before committing" early in a long session. That sentence exists only in the conversation history, so a later compaction may drop it. Written in the project-root CLAUDE.md, the same rule comes back after each compaction and loads again in the next session. Project conventions, architecture notes, and "always do X" rules belong in that file.